**Q: Am I right that math lessons from the `k12-lesson-plan-creation` skill follow the same phases whether or not I use Illustrative Mathematics?**

You are. The skill's math reference, in Anthropic's k12-teacher-skills repository, prescribes Launch → Explore → Discuss → Synthesize → Exit Ticket on both curriculum branches. When Illustrative Mathematics (IM) use is confirmed, Claude is told to use that sequence exactly and to apply IM-specific features. When IM is not confirmed, the same five phases apply as a problem-based lesson, without IM terminology. The branches differ in routines and vocabulary, while the order of phases stays fixed. For all lessons, Claude is also told to keep the overall timing and the timing of each part realistic, and not to overload the lesson.